**Q: We just moved our browser agent to Claude Opus 4.7. I take it we should keep sending 720p screenshots as before?**

Anthropic suggests going higher. Its May 13, 2026 guide, "Best practices for computer and browser use with Claude", recommends starting with 1080p screenshots when you use Claude Opus 4.7. Anthropic says that 1080p brings a meaningful quality lift over 720p on that model and provides a good balance between token use and performance. The size fits because Opus 4.7's API image limits are a 2576-pixel long edge and 3.75 megapixels in total. The advice is specific to Opus 4.7: on the Claude 4.6 family (Opus 4.6, Sonnet 4.6, Haiku 4.5), 1920x1080 exceeds the pixel limit.